**Am I right that Claude can remove things through the Ninout connector too, and fetch AI lookup data, rather than only adding to forms?**

You're right on both counts. The Ninout connector for Claude, which serves the platform behind Ask One, CREATIVE SURVEY, and Fan Fan Fan, includes these deletion tools:

```
delete_question
delete_answer_item
delete_sub_item
delete_variable
delete_questionnaire_variable
delete_lookup
delete_ai_lookup
delete_complete_action
delete_service_integration
delete_creative
```

Its retrieval tools include two for AI lookups, one named for the request and one for the response:

```
get_ai_lookup_request
get_ai_lookup_response
```

Many of the deletion tools mirror a creation tool, such as `delete_question` and `create_question`, or `delete_answer_item` and `add_answer_item`. Using any of them requires an account for one of the three services and a contract for the Ninout MCP option.